When the company being valued is mature or stable, a discounted cash flow (DCF) model should center on how it generates cash and allocates capital. The recommended settings for that case are 3-5 projection years, growth of GDP +1-3%, stable margins and a weighted average cost of capital (WACC) of 7-9%. These figures belong to the "Mature/Stable Companies" variation in the dcf-model skill of Anthropic's anthropics/financial-services repository.